**Reverse Index: Which Requests End at Each Current Claude Model ID**

Most lookups start from a name and end at a Claude API model ID. This index runs the other way, which helps when you need to explain why several different requests produced the same ID.

**`claude-sonnet-5-6` (Claude Sonnet 5.6).** The plain word "sonnet" leads here, along with "sonnet 5.6". Attribute phrasings for Sonnet do as well, including "newest sonnet", "latest sonnet" and "cheapest sonnet". The last of these does not send a developer back to an earlier Sonnet version. This ID is also the suggested replacement for three models that are retired on the Claude API: Claude Sonnet 3.5, Claude Sonnet 3.7 and Claude Sonnet 4, which some people call Sonnet 4.0. Amazon Bedrock and Claude Models on Google Cloud (Google managed) set their own retirement schedules.

**`claude-haiku-5-5` (Claude Haiku 5.5).** This ID answers "haiku", "haiku 5.5", "newest haiku" and "latest haiku". It is also the ID for a developer who names no family and wants a fast or cheap model.

**`claude-opus-5-6` (Claude Opus 5.6).** The unversioned name "opus" resolves to this ID, as does "opus 5.6".

**`claude-mythos-5-2` (Claude Mythos 5.2).** The name "mythos" arrives here only when the organization is verified.

**`claude-fable-5-2` (Claude Fable 5.2).** The name "fable" resolves to this ID. It also receives "mythos" requests from organizations that are not verified.

The word "cheap" therefore appears under two entries. On its own it selects `claude-haiku-5-5`, while "cheapest sonnet" stays in the Sonnet family and selects `claude-sonnet-5-6`.